The Astravue App is a plugin listed in the Claude marketplace at claude.com/marketplace/plugins/astravue. Its listing describes it with the line "Manage projects, tasks, and team workload in one place." The page carries an "Add to Claude" link, through which the app can be added to Claude so that a user can work with an Astravue workspace from a conversation.